App Attest is Apple's service for proving that an installed app is a genuine, unmodified build, and Claude for Foundation Models (a beta Swift package) can authenticate with it. Each installation proves that it matches the app you registered. Anthropic responds by issuing the device a short-lived access token, with usage billed to your workspace. No API key ships in the app, and you operate no proxy. One restriction applies: this method is available only when the app's requests go to the Claude API at `api.anthropic.com`.